Creating an extra key won't raise throughput on the beta Claude Tag API for Claude Enterprise organizations, because every key draws on the same organization-wide allowances. `POST` and `DELETE` calls can burst to 60 before settling at 1 per second, while `GET` calls can burst to 120 before settling at 2 per second. The organization's other Admin API limits are kept apart from these. Running out produces `429 Too Many Requests`, whether from the changes budget or the reads budget.